**What do I get back after running a deployment on the Claude API?**

The beta Run Deployment Now endpoint, `POST /v1/deployments/{deployment_id}/run`, responds with a `BetaManagedAgentsDeploymentRun` object. This object, called a deployment run, documents one execution of the deployment. It is persistent and append-only, and it covers a single execution rather than the deployment as a whole. Its purpose is narrow: it notes whether creating the session succeeded or failed, with no tracking of the session's lifecycle. In the example JSON response, the object's `type` field reads `"deployment_run"`.